**Q: If I set a Microsoft 365 write tool to Always allow, could an unattended job send mail with nobody checking?**

Yes, it could. When an admin sets a write tool in Claude's Microsoft 365 connector to Always allow in Organization settings > Connectors, Claude may use that tool without asking anyone first. That includes "Automatically approve" mode and some scheduled tasks, such as a cloud scheduled task set to "Automatically approve" or a Claude Code routine.

The stricter setting has a cost too: scheduled tasks can lose access to tools set to Needs approval. If a routine relies on sending an Outlook email, for example, moving that tool to Needs approval can cut the routine off from it. Each write tool has its own setting, so decide tool by tool.